The Claude API's Remove a Telemetry Destination Workspace endpoint returns 404 when the workspace given in the path isn't on the destination's workspace list. The call, `DELETE /v1/organizations/telemetry_destinations/{destination_id}/workspaces/{workspace_id}`, succeeds with 200 for a listed workspace, and an unlisted one is reported as an error instead. That case is separate from a destination whose `workspaces.type` is `all`, which has no list at all and gets a 400.